**Q: Is the Claude Tag API only for hooking Bundles up to Slack, or can I edit what's inside a Bundle too?**

You can do both. A Bundle is a named set of access for Claude, and the Claude Tag API lets you attach it to or detach it from Slack channels and workspaces. The parts you can change include its instructions for Claude, its GitHub repositories, the plugins it loads, its credentials for outside services, and its allowed and blocked domains. The API is a beta for Claude Enterprise organizations only. This Python call replaces a Bundle's instructions:

```python
client = anthropic.Anthropic()

bundle = client.beta.organization.claude_tag.bundles.update(
    "capp_011CZkZjLP1cWxj5EtMmdgbq",
    instructions="Look for an open issue before you file one.",
)
```